**Do late results have to follow the order of the original calls? And can I open the message with a line of text?**

The order among results is free, but the text can't lead. With async tools on the Messages API, a late result is a `tool_result` block sent after a call was first answered with `status: "running"`. A message with late results obeys the rule for every `user` message: all `tool_result` blocks come before any text. Among themselves, those blocks can be in any order, so the result for a build that was called second can precede the result for a test run that was called first. Any text, such as a message that the user typed during a wait, goes after the last `tool_result` block.